Knowing only a proposal's number is enough to find it in the Model Context Protocol (MCP) documentation. If a colleague mentions SEP-1850, a Specification Enhancement Proposal for MCP, the reader appends the digits to `/seps/` on the MCP docs site and visits `/seps/1850`. The general pattern, which works for each SEP, is `/seps/<number>`.